**Q: Zoom Meeting SDK, Unreal. Callbacks go in before the user gets meeting controls, correct?**

Correct. The Unreal join/start pattern in the partner-built Zoom plugin for Claude says to bind wrapper event callbacks before user-interactive meeting controls. The wrapper is the layer through which Unreal code uses the Meeting SDK, and its event callbacks are the handlers your code attaches to wrapper events. Binding them is the fourth and last step in the pattern's sequence. It is listed after initializing the wrapper SDK context, authenticating with a backend-provided short-lived token or signature, and triggering join or start through the wrapper API.